**Planning a roadmap around a model's lifetime**

Tomás maintains a phishing detection gateway and is drafting a twelve-month engineering plan. His manager asks whether the model underneath could disappear mid-year and force an emergency rewrite.

For Claude Mythos 5, the lifecycle details answer this:

- Released: June 9, 2026
- Status: Active (verification required)
- Retirement: not sooner than June 9, 2027

The status says the model is active and that access depends on the organization being verified through Anthropic's verification programs. The retirement entry is an earliest date. Claude Mythos 5 will not be retired before June 9, 2027, one year after release, but that date is not an announced shutdown day.

Tomás can rule out retirement of `claude-mythos-5` before then. Any part of the plan extending past June 9, 2027 falls outside the commitment, so he can schedule migration work ahead of that date.